**Old measurements don't describe the new model**

Cost figures, latency numbers and a chosen effort level all came from Claude Opus 5, and they need measuring again once traffic is on `claude-fable-5-2`. Workloads using fast mode should compare against fast mode prices. Instructions deserve a second look as well: system prompts, skills and anything else written for an earlier model. The measurement step for effort, comparing levels on your own evals with Claude Fable 5.2, is called the effort sweep.